An allowlist in a film-festival submissions tool decides which Claude models may run the step that turns entry forms into JSON of a fixed shape. The maintainer is refreshing it with 5-series models and needs exact IDs.

The step relies on structured outputs, a stable feature that has Claude reply in JSON fitting a schema. These 5-series models support it:

- Fable: `claude-fable-5-2`, `claude-fable-5-1`, `claude-fable-5`
- Mythos: `claude-mythos-5-2`, `claude-mythos-5-1`, `claude-mythos-5`
- Opus: `claude-opus-5-6`, `claude-opus-5-5`, `claude-opus-5`
- Sonnet: `claude-sonnet-5-6`, `claude-sonnet-5-5`, `claude-sonnet-5`
- Haiku: `claude-haiku-5-5`

That makes thirteen IDs, three each for four families and a single Haiku entry. One more supported model, `claude-mythos-preview`, carries no version number in its ID, so a filter that matches on "5" would miss it and the maintainer should add it by name.